**Listing review cases with AWS credentials**

No `Authorization: Bearer` API key header appears when curl lists compliance review cases through Claude Platform on AWS. The caller provides an AWS access key ID and secret access key through `--user`, and a session token through `x-amz-security-token`. Curl then signs the request to the beta List Review Cases endpoint because of the `--aws-sigv4` option, which turns on AWS SigV4 signing.

```bash
curl https://aws-external-anthropic.$AWS_REGION.api.aws/v1/compliance/review/cases \
    -H 'anthropic-version: 2026-10-21' \
    --aws-sigv4 "aws:amz:$AWS_REGION:aws-external-anthropic" \
    --user "$AWS_ACCESS_KEY_ID:$AWS_SECRET_ACCESS_KEY" \
    -H "x-amz-security-token: $AWS_SESSION_TOKEN" \
    -H "anthropic-workspace-id: $ANTHROPIC_AWS_WORKSPACE_ID"
```